**Our board heard that Claude Corps is fully funded and concluded that we wouldn't have to do anything except give the fellow a desk. Did they get that right?**

They did not. Claude Corps, Anthropic's program that places AI-trained, early-career fellows in nonprofits for 12 months, does fully fund its fellows, but Anthropic also sets out what it asks of host organizations. Those expectations include naming a fellow supervisor and providing systems access. Hosts are also asked to join the host community of practice. A further request looks past the placement itself: a host should develop a plan for sustaining the work beyond the fellowship year. Anthropic presents these items as part of what it takes to be a great host.